An open-source maintainer has a group of agents working through her issue backlog: some triage reports, some write fixes, some review them. She suspects one of them is consuming far more tokens than its job deserves, and she wants to find it and halt it.

These agents are orchestrated by dynamic workflows, a Claude Code feature in research preview. The command that gives her a view into them is:

```
/workflows
```

In Claude Code, `/workflows` shows each agent's token usage, and the user can stop an agent at any time. She can compare the agents' figures, find the expensive one and stop it without waiting for it to finish. The June 30, 2026 Claude Code article "Loop engineering: Getting started with loops" includes this command in its advice on reviewing usage, and notes that dynamic workflows can spawn hundreds of agents.